Message threads have the same release status wherever they are offered: beta. The feature lets the Claude Messages API keep a conversation for a short time so that later requests include only new messages, and its beta header is `message-threads-2026-08-12`. The platforms that offer it are the Claude API, Claude Platform on AWS, Claude Models on Google Cloud (Anthropic managed) and Microsoft Foundry.